Tessera AI handles data movement during a migration through automated mapping, cleansing and validation. Governance and audit trails are built in, according to its Claude Marketplace listing, which groups these functions under the heading "Move data without surprises." Tessera AI is an enterprise transformation platform powered by Claude, and data migration is one of several tasks its listing says it covers.